**Requiring approval for a custom tool, or blocking it**

To have your `canUseTool` callback weigh in on a custom tool even though `allowedTools` lists it, mark the tool `always_ask`. To block Claude's calls to it, mark it `always_deny`. Both are values of `permission_policy`, a field that the Claude Agent SDK supports from v0.3.301 in TypeScript and does not offer in Python. One caveat applies in `auto` and `plan` permission modes: without an explicit `destructiveHint: true` annotation, some `always_ask` calls may be approved by the auto mode classifier instead of your callback.

```typescript
tools: [{ name: "get_temperature", permission_policy: "always_deny" as const }]
```